Farid works for a company that books ferry trips, where the fare depends on the sailing date and several operators may sell the same crossing. He assumes he will have to add new fields to the product schema before an assistant can search by date.

In a backend scaffolded by `/scaffold-commerce-agent`, part of Anthropic's commerce-builder plugin, the schema stays as it is. Search dimensions specific to a domain go in `SearchFilters.attributes` and are described in `domain_search_notes`. Farid's sailing date is such a dimension. A price that depends on the request, a date, or an account states its context in `Product.attributes`, so each fare says which date it belongs to.

For the competing operators, the rule is that when several sellers offer one item, the backend returns the offer it would sell. These choices are written into the project's decision record in `CLAUDE.md`.